**Q: What exactly is an "operator service account" in Linked billing? The term is unfamiliar to me.**

A service account is a non-human account in your Claude organization, and your back end calls the Claude API as one. The operator service account is the service account that you select for a given OAuth app in Linked billing, the Claude Platform beta that lets customers pay for your product's Claude usage through their own organization. No other account can bill that app's linked customers.

The pairing is exclusive: each app needs an operator of its own, so pick a service account that isn't already the operator of another app. You select it in the Claude Console, on the app's **Client authentication** tab under **Operator service account**, and then click **Save**.